**Questions and answers: knowing what a Claude API request costs before it runs (TypeScript SDK)**

*What can I do about cost from TypeScript code?*
Two strategies are available with `@anthropic-ai/sdk`. Prompt caching makes repeated context cheaper, and token counting measures a request before you send it. The answers below cover the second.

*Which method counts tokens?*
`client.messages.countTokens`. It reports how many input tokens a request contains ahead of the actual call, so you can work out the input cost in advance.

*What do I pass to it?*
Give it the `model`, the `messages` array and the `system` prompt that you plan to send.

```typescript
const countResponse = await client.messages.countTokens({
  model: "claude-opus-5-6",
  messages: messages,
  system: system,
});
```

*Where is the number in the response?*
In the `input_tokens` field, here `countResponse.input_tokens`.

*Does the response give me a dollar amount?*
The field holds a token count, and you convert it yourself by multiplying by the model's price per input token. For `claude-opus-5-6`, input costs $4 per 1M tokens, which is $0.000004 for each token:

```typescript
const estimatedInputCost = countResponse.input_tokens * 0.000004; // $4/1M tokens
console.log(`Estimated input cost: $${estimatedInputCost.toFixed(4)}`);
```

A count of 30,000 tokens would print `Estimated input cost: $0.1200`. The `toFixed(4)` call keeps four decimal places, so small amounts remain visible.

*Can I reuse the constant for another model?*
The value `0.000004` is the `claude-opus-5-6` rate. For a different model, substitute that model's per-token input price.

*Is this the total cost of the request?*
It is the input side only, because the calculation uses `input_tokens` and the input price.